An IT systems engineer at a university has been asked to roll out a Zoom app to all staff. He would like to script as much as possible and wonders whether to begin with the programming interface or with the approval rules.

The enterprise app deployment guide in the Zoom plugin for Claude, found in Anthropic's `knowledge-work-plugins` GitHub repository, puts the concepts first. It lists two of the plugin's skills in a set order. The first is `zoom-general`, whose purpose is to understand Zoom Marketplace deployment and approval concepts. The second is `zoom-rest-api`, which is marked optional and serves to automate admin tasks, only where that automation is supported.

For the engineer, this means starting with `zoom-general` and turning to `zoom-rest-api` afterward if he still wants scripts. The "where supported" condition means he should not assume that every admin task can be automated.